**Q: We're reorganizing accounts internally and thought we'd issue fresh user profiles to our EFS customers as part of it. Any reason not to?**

Yes. On Claude Platform, a customer you still serve under Enterprise Frontier Safeguards (EFS) should keep the same user profile. If one does have to be replaced, there is a limit on changes, and the replacement needs to stay within it.

Deleting the old profile has side effects as well. It removes the eligibility mark, which also covers zero data retention (ZDR), so a customer who keeps ZDR must first move to a new, approved user profile. The API also refuses the delete until every workspace linked to the profile is archived, and archiving can't be undone.